`@modelcontextprotocol/codemod` is the official tool for rewriting an MCP (Model Context Protocol) server built on the v1 TypeScript package, `@modelcontextprotocol/sdk`, so that it targets v2 of the SDK. The Node/TypeScript MCP Server Implementation Guide (SDK v2), part of the mcp-builder skill in the anthropics/skills repository, says to run it at the package root:

```bash
npx @modelcontextprotocol/codemod@latest v1-to-v2 .
```

Running the command is only the first half of the job. The codemod marks places in the code that need attention, and the developer then fixes those marked places.